Some requests to a board-game publisher's rules-question sorter report far more generated tokens than others, even though every visible answer is about the same length. The developer suspects a metering bug, since the Claude API requests say nothing about reasoning.

Thinking can explain the gap. Thinking tokens are counted in the output tokens, and a request with no thinking setting leaves thinking at the model's default, which is different from switching it off.

Anthropic's answer-format test of August 2026 showed this on Claude Sonnet 5. The requests in that 20-issue triage job carried no thinking setting, and about half of the responses included thinking, with those tokens in the reported output totals. That share belongs to that model and job. The publisher's developer should budget from the reported output token counts, which include thinking, and not from the length of the text that customers see.